**Q: I figured the `anthropic` library would turn the articles into vectors in the Claude Cookbook's RAG tutorial with MongoDB, since it's a Claude app. Which call does that?**

Embeddings in that March 2024 tutorial come from VoyageAI, through its official Python client `voyageai`. Claude's role is to generate responses from the retrieved context. The notebook builds a client with a key stored in Google Colab secrets and embeds with the `voyage-large-2` model:

```python
import voyageai
from google.colab import userdata

vo = voyageai.Client(api_key=userdata.get("VOYAGE_API_KEY"))
embedding = vo.embed(text, model="voyage-large-2", input_type="document")
```

The `vo.embed` call sits inside a helper function named `get_embedding`, where `text` is the string to embed. The helper returns `embedding.embeddings[0]`, the first vector in the response.